`claude self-hosted-runner orchestrator` is the Claude Code subcommand that starts the orchestrator for on-demand runners in a self-hosted environment, a feature in public beta on Team and Enterprise plans. The orchestrator polls Anthropic for spawn requests and runs a hook for each one. It takes the environment secret through `--environment-secret-file` and a hooks directory through `--hooks-dir`. That directory has to contain an executable script named `spawn-runner`.

```bash
claude self-hosted-runner orchestrator \
  --environment-secret-file /etc/claude/environment-secret \
  --hooks-dir /etc/claude/hooks
```